# Test plan for a Python event handler on Managed Agents async tools

The code under test is `handle(event)`, a function that receives each event of a Claude Managed Agents session created with `async_tools={"type": "enabled"}` and returns `True` when the turn is over. Tool-use events carry `evaluated_permission`, which says whether a call may run, needs approval or is refused.

## Dispatch

| Event | Permission | Expected |
|---|---|---|
| `agent.tool_use`, `agent.mcp_tool_use`, `agent.custom_tool_use` | `ask` | a confirmation thread starts |
| `agent.custom_tool_use` | `allow` | the tool starts in a thread |
| `agent.tool_use`, `agent.mcp_tool_use` | `allow` | the client starts nothing |
| any of the three | `deny` | nothing runs |
| `agent.custom_tool_use` | any other value | an error is raised |

## Confirmation echo

1. Feed a custom call with `ask`. It must land in the `asked` dictionary of waiting calls, and the tool must not start yet.
2. Feed the server's echo, a `user.tool_confirmation` event with `result == "allow"`. The tool starts.
3. Repeat with `"deny"`, and again with a call that already has a result. Neither case starts the tool.

## Threads

- Two `ask` events in a row show one prompt at a time, because approvals share a `threading.Lock`.
- An unanswered approval doesn't block exit, since its thread has `daemon=True`.
- A running custom tool finishes before exit, since its thread isn't a daemon.

## End of turn

```python
elif event.type == "session.status_idle":
    if event.stop_details:
        print(f"Stopped early: {event.stop_details.type}")
    return event.stop_reason.type != "requires_action"
return event.type == "session.status_terminated"
```

Check that an idle with `requires_action` returns `False`, that any other idle and `session.status_terminated` return `True`, and that an early stop such as a refusal prints its type.